**Q: Volume mounts in the Claude Platform MCP tunnel Compose stack: what goes where, and who can write?**

In the programmatic-access Compose file for MCP tunnels (research preview), the `mcp-proxy` service has two mounts and can write to neither. Its configuration file lands at `/etc/mcp-gateway/config.yaml`, and the data directory lands at `/data`:

```yaml
volumes:
  - ./config/mcp-proxy.yaml:/etc/mcp-gateway/config.yaml:ro
  - ./data:/data:ro
```

The `setup` service, which provisions the tunnel and writes its output to `/data`, mounts the same host directory without the `:ro` suffix, which leaves it writable:

```yaml
volumes:
  - ./data:/data
```

Note that the config file is called `mcp-proxy.yaml` on the host and `config.yaml` inside the container.